After a service account is added to a workspace through the Claude API, the example 200 response reports the `service_account_id`, the `workspace_id` and the `workspace_role`. Alongside them come `created_by_actor_id`, `implicit` (`true` in the example) and a `type` of `"service_account_workspace_member"`. This body, sent back by the beta endpoint `POST /v1/organizations/workspaces/{workspace_id}/service_accounts`, is a `BetaServiceAccountWorkspaceMember` object.